A university chaplain is putting together resources for new Muslim students and has come across a tool for finding mosques and prayer times. Before passing it on, he wants to know who is behind it and whether anyone has checked that they are who they claim to be.

The listing for the Masjidbox plugin in the Claude marketplace answers both questions. The plugin is made by Masjidbox, and its developer tier is Verified. The marketplace explains the term this way: "Verified plugins come from developers whose identity Anthropic has verified." The statement concerns the identity of the developer, so the chaplain can tell students that Anthropic has verified who makes the plugin.

He can also note its two marketplace categories, Faith and Reference docs.